**Why a generic support reply counts as wasted effort**

A draft that opens with "Dear Customer," continues with "We apologize for any inconvenience" and signs off "Sincerely, Customer Support" does not read as something a small business owner would write. Such bland corporate wording ends up being rewritten from scratch, so the work of drafting it is lost. This reasoning comes from the gotchas reference file for ticket-deflector, a skill in Anthropic's small-business plugin. That file places the skill's value in replies to customers that sound as though the owner wrote them personally.